Kenji volunteers as the technical person for a community radio station, and he wants its Zoom event feed to pick up again after the connection drops. He has clicked through every Zoom Marketplace screen looking for an identifier to reconnect with and found nothing. The websockets skill of the partner-built Zoom plugin for Claude (repository anthropics/knowledge-work-plugins) explains why: the value he needs, `ZOOM_SUBSCRIPTION_ID`, is not in the Marketplace UI at all.

`ZOOM_SUBSCRIPTION_ID` is the persisted subscription identifier used to reconnect or resume a Zoom WebSocket subscription, and it is needed after setup. It arrives in the response of the subscription create API. Kenji's app therefore has to call the subscription API, take the identifier from that response, and store it itself. The skill lists it among the standard `.env` keys, so that name is where the saved value belongs.